Permission rules, such as `Read` deny rules, are the control that administrators use for Claude's file and web tools in Claude Code. They are needed because those tools operate outside the file, host, and credential limits of an organization's Bash sandboxing policy. That policy has the operating system restrict Claude's shell commands, so deploying it through managed settings leaves the file and web tools unrestricted by its limits. An administrator adds permission rules alongside the policy to govern them.